**Q: Did Alan Cowen work with any big tech companies before Hume AI?**

He did. His PhD research at Berkeley on using AI to understand human emotions led to collaborations with the affective computing teams at Google and Facebook, according to Anthropic's Hume AI case study. In those collaborations he argued for integrating deeper emotional understanding into AI models. His own account of the period: "I was an early advocate within those organizations for building empathy into AI models." Cowen then founded Hume AI in 2021, having recognized the need for more comprehensive data and research.